**Should a blank thinking block be sent back to Claude?**

Code that builds the next Claude API request from earlier turns may be tempted to filter out thinking blocks with no text, on the assumption that they are broken or useless. Keep them. Blank text doesn't invalidate a block, and it should travel back to the API along with the rest of the assistant turn, with no special treatment. What decides whether an empty thinking block is valid is whether it carries a `signature`.